**Is pausing an agent harmless?**

*I figured **Pause agent** just freezes things, and resuming puts everything back as it was. We have a flagged agent on self-hosted Claude Managed Agents and I'm about to click it.*

Resuming does not put everything back. Pausing an agent that risk detection flagged has three effects:

- Every running session of the agent stops.
- New sessions are blocked.
- The sandboxes of all of its sessions end.

The first two effects ease after a resume: new sessions can start again, and a stopped session continues at its next message. The third is lasting, because resuming doesn't restore the sandboxes. That loss covers all of the agent's sessions, including those that weren't flagged, so weigh it before you confirm the pause.